A photographer who codes her own gallery-publishing tool has helper scripts written for a recent Bash. She plans to let an agent run them on her studio MacBook and figures a Homebrew upgrade of the shell will make everything line up.

It won't change which shell the agent gets. In Claude Managed Agents self-hosted sandboxes (beta), the `ant` worker, the process that executes the agent's tool calls on her machine, has a bash tool. On macOS that tool runs the system Bash 3.2 at `/bin/bash`, even when Homebrew has installed a newer version. Bash 3.2 is therefore the version to test the agent's shell commands against. The `ant` worker also supports Linux hosts that have `/bin/bash` at that exact path.

A second macOS condition applies if her sessions use memory stores: the host has to be prepared first.